# Five shortcuts that look safe before an upgrade

Operators preparing self-hosted Claude Managed Agents for 0.20.0 sometimes propose the shortcuts below. Each one conflicts with how the shutdown works.

**"Stop the server first so nothing new arrives."** New work is blocked by stopping your clients from sending messages. The server has to keep running while sandboxes stop, or the sandboxes lose any memory store files that they haven't saved. On Kubernetes, the order is sessions, outside workers' sessions, the dispatcher and sandbox pods in each environment, and then the servers.

**"Argo CD can stay on for a short window."** Automated sync can undo your changes and restart what you stop. Turn it off first. Leave it off until everything runs again and the tool's source matches what you deployed.

**"Outside workers will be handled with the rest."** Workers that run outside the Kubernetes sandbox chart or the Docker Compose stack need each session stopped gracefully. Address those requests to your server, not `api.anthropic.com`, and continue only when no work item is `stopping`.

**"No session is running, so stop the whole Compose stack now."** Idle sandboxes still need to save memory store files. Wait 1 minute longer than `CMA_SANDBOX_MAX_IDLE` in the old `.env`, which makes 2 minutes by default. Then run `docker compose stop sandbox` in the old Compose directory, with `cma-egress` added if you use the egress gateway. The backup needs the database, so the other services stay up.

**"That session is paused, so ignore it."** A session paused individually in 0.14.0 can run again after the upgrade. To hold it, pause its agent before you upgrade, knowing that every session of that agent stops.